**The model catalog and the two kinds of fields that change it**

A self-hosted Claude Managed Agents server includes a built-in model catalog. Operators alter it with `models.settings`, a map keyed by model ID that has no default and exists only in the settings file. An entry either adds a model or modifies one. A modification can be sparse, because any field left out of an entry for a catalog model retains its built-in value.

Some fields describe what the model accepts:

| Field | What the model accepts |
| --- | --- |
| `fast_supported` | `speed: "fast"` |
| `inference_geo_supported` | `inference_geo` |
| `forced_tool_choice_supported` | A request that forces it to call one tool |
| `system_message_supported` | `system.message` events in its sessions |
| `effort_supported` | An effort level |

Two of these deserve care. `system_message_supported` should become `true` only after you confirm that your inference provider accepts a `system`-role message on the model. `forced_tool_choice_supported` has a narrow reach: the server forces a tool only to run a `web_search` or `web_fetch` call, and `false` means it never forces one on this model.

Other fields set what the server asks for. `thinking` selects the mode, `enabled` or `adaptive`. `thinking_budget` is the token budget sent with `thinking: enabled`. `max_tokens` is the value for each model call and can't be higher than the model's output limit.

This entry changes one field of each kind. Replace the placeholder key with a catalog model's ID:

```yaml
models:
  settings:
    your-catalog-model-id:
      forced_tool_choice_supported: false
      max_tokens: 32000
```

The model's thinking mode, effort levels and remaining capabilities stay as built in.